**"Who can tag Claude" in Claude Tag setup**

"Who can tag Claude" is a choice that Claude Tag added in the Claude Code 2.1.359 release on January 5, 2027. It sits in the launch step of Claude Tag setup for Slack. With it, Owners can limit who is able to use Claude, and they can do so before Claude goes live.